**I use Claude Code in VS Code, and Claude used to decide whether a subagent ran in the background. Lately it always seems to be background. Did that choice go away?**

For the main conversation's subagents, it did. Claude Code 2.1.302 changed the desktop app and VS Code to always run the main conversation's subagents in the background, matching what the terminal does, rather than letting Claude choose.

Nested calls follow a different rule from the same release. When a subagent makes its own Agent calls, those now run in the foreground by default in `claude -p`, the Agent SDK, the desktop app and VS Code. In VS Code on 2.1.302, then, top-level subagents are always background, while a subagent's own Agent calls default to the foreground.